Yuki builds the admin settings for a project-tracking tool that has a Claude connector. A customer pastes in an address beginning with `identity.anthropic.com`, and Yuki considers pulling the last path segment out of it to store as the customer's Claude organization ID.

That would record the wrong thing. The address is the issuer URL for Claude-issued assertions in Enterprise Managed Auth, available on Claude Team and Enterprise plans. With this kind of issuer, Claude itself issues and signs the identity assertion, the JWT exchanged for an access token, under a URL belonging to the customer's Claude organization:

```
https://identity.anthropic.com/issuers/<issuer-id>
```

The `<issuer-id>` differs for each Claude organization, and it isn't the organization's ID. Yuki should treat the URL as an issuer that this customer's workspace trusts.